# Worked example: three alerts land together under the oncall-kit

Suppose a team uses Anthropic's oncall-kit (a reference implementation, not maintained) and has pasted routine 2 from `templates/routines.md`:

```
@Claude watch {{#alerts-channel-1}} and {{#alerts-channel-2}}. When a new
alert lands, run the triage skill from the repo and post the diagnosis in
its thread — correlate across channels first, per the skill. If several
alerts land together or relate to an open incident, triage them as one
batch per the skill: one diagnosis naming every alert it accounts for,
never one post per alert. Propose fixes only — never execute anything.
```

**The alerts fire.** The team's deterministic alerting, PagerDuty or an equivalent, posts two alerts in the first channel and one in the second. One is page-worthy, so the tool pages a human directly. Claude has no part in this step: the kit keeps it out of the detection path, leaves the existing alerting as the source of truth, and gives Claude the standing role of watching the channels and triaging what fires.

**Triage runs once.** The routine calls for correlating across both channels first, then using the triage skill, a markdown instruction file in the repo, on the three alerts as one batch. The intended output is a single diagnosis that names all three, with any fix offered as a proposal.

**The shadow variant.** During the shadow period, the team changes the wording so that the diagnosis is posted in `{{#review-channel}}` instead of the alert's thread, and grades the diagnoses daily per `eval/replay.md`.

**A third channel.** Someone then suggests adding a high-volume channel whose alerts are rarely actionable. The template advises against watching it and says to fix those alerts first, because channel coverage is the one thing the team controls that dominates token cost.